The "state of the debate" section of a literature review is something Claude can draft from the argument map it has already drawn in the conversation. The map serves as the outline. Claude writes one paragraph for each cluster of papers and one for each tension line between camps, and the user edits from there. A prompt that does this: "Draft the 'state of the debate' section for my lit review from this map. One paragraph per cluster, then one per tension line."